Judgment, the recommendation and the advice stay with the financial advisor, while collecting, organizing, summarizing, comparing and presenting information falls to Claude. Anthropic sets out this division in the README for Claude for Financial Advisors, its plugin for Claude Cowork. The same document characterizes the plugin as educational and operational support and states that it is not investment advice, legal advice or tax advice.